**Detecting a stale-version update in the Managed Agents API**

An update to an agent that supplies an out-of-date `version` clashes with the agent's present state, and the Claude Managed Agents beta rejects it. The same response covers other requests that are at odds with a resource's current state. A handler for this case must not compare the `message` string, since its wording may be altered. The thing to test is the HTTP status, 409, which accompanies the error type `conflict_error`.